A library's reading-recommendation assistant runs several searches per patron question, checking reviews, series order, and similar titles. The developer wants replies that are quick and smart enough for routine questions, and would like each search session to burn fewer tokens.

Claude Sonnet 4.6 suits this workload. Anthropic launched it on February 17, 2026 as a balanced model combining speed and intelligence for everyday tasks. The launch highlighted improved agentic search performance, the kind of multi-step lookup this assistant does, while consuming fewer tokens.

For harder requests, such as assembling a themed reading list, Claude Sonnet 4.6 supports extended thinking. It also supported a 1M token context window, in beta at launch and out of beta on March 13, 2026. The web search tool was available with no beta header as of February 17, 2026.